**If an image has no C2PA credential, I can conclude it didn't come from Claude's code execution tool. Correct? And how do I check for one?**

That conclusion doesn't hold. On the Claude API, supported media files from the code execution sandbox carry a C2PA Content Credential (a signed manifest in the metadata) when downloaded through the Files API, but later handling can remove it. Re-encoding the file, converting it to another format, taking a screenshot of it, or running it through a tool that strips metadata all drop the credential. An unmarked file may still have been produced with Claude.

To verify a credential, open the file in any C2PA-compatible tool. One option is c2patool, an open-source command-line utility.